**`GET /v1/sessions/{session_id}/resources` in each SDK**

`GET /v1/sessions/{session_id}/resources` lists the resources of a Claude Managed Agents (beta) session, such as its mounted GitHub repositories, along with the ID of each. The call is spelled differently by language:

| Language or tool | Call |
| --- | --- |
| Python, TypeScript, Ruby | `client.beta.sessions.resources.list()` |
| Go, C# | `client.Beta.Sessions.Resources.List()` |
| Java, Rust | `client.beta().sessions().resources().list()` |
| PHP | `$client->beta->sessions->resources->list()` |
| CLI | `ant beta:sessions:resources list` |